**Meets, equals, exceeds, or risk accepted**

Four situations give an automatically checked control a `passed` rating in Security posture results from the Claude Compliance API. A current value that meets the recommendation is reported with the `status` `passed`. One that equals it is `matches_profile`, and one that is stricter is `exceeds_baseline`. In the fourth situation the value falls short and the check fails, but an accepted risk is in effect. Directory sync (SCIM) with `current_value` "Off" and `desired_state` "On" can be rated `passed` this way. To separate such controls from those whose check succeeded, look for the status `failed_check_accepted_risk`.